**Q: A third-party tool I'm configuring has a settings field that just says "key" for Claude. What goes in there?**

A Developer API key. It is the Claude API credential for two situations: a tool that asks for a key, like yours, and a server with no identity provider (a service that gives a workload a signed token saying what it is). The key is a secret that you create and that is sent with each request, and it reaches one workspace or several.

The Claude Console labels a Developer API key simply an "API key" and lists these keys on its **API keys** page. Don't paste in an Admin API key: that kind manages and reports on an organization and can't call Claude.